A tattoo studio's booking site, written in Ruby, turns client ideas into design briefs with non-streaming Claude calls. The developer would rather show "we couldn't draft this one" than an error page when both the main model and its backups let a request down.

Ruby's client-side refusal fallback middleware (beta) behaves that way. It is `Anthropic::BetaRefusalFallbackMiddleware`, and its state is passed per request:

```ruby
state = Anthropic::BetaFallbackState.new
# on the beta-namespace Create a Message call:
#   request_options: {fallback_state: state}
```

When a non-streaming retry returns an error, the Ruby SDK runs the next entry in the fallback list. If the last entry fails too, the caller receives the refusal. The site should therefore check for `stop_reason: "refusal"` on the result. An error on the first request still comes back as usual.